A laundry pickup service plans to move its customer-chat agent from Claude Opus 4.8 to Claude Opus 5 by editing one line of configuration. The budget spreadsheet assumes that the prompts carry over untouched and that spending will hold steady.

That assumption can fail. In Anthropic's support-desk evaluation, prompts written for Claude Opus 4.8 cost more per ticket on Claude Opus 5, with no change in accuracy. A newer Claude model follows instructions that compensated for an older one to the letter, which adds paid tool rounds and writing.

The migration should therefore include a prompt audit. In Claude Code, the developer runs the Claude API skill's command:

```text
/claude-api prompt-audit
```

In the same evaluation, audited prompts made Claude Opus 5 cheaper than the unaudited version and more accurate.